Saturday night is the database upgrade, and the platform lead wants production alerts silenced for the length of the maintenance window.

In Datadog this is a downtime, a scheduled period that suppresses monitor notifications. According to the endpoint reference in the `datadog-api` skill of Anthropic's claude-tag-plugins repository, he creates it with `POST /api/v2/downtime` and a body of this shape:

```json
{"data":{"type":"downtime","attributes":{
  "scope":"env:prod",
  "schedule":{"start":"...","end":"..."},
  "monitor_identifier":{"monitor_tags":["*"]}
}}}
```

Two fields are required: `scope` and `monitor_identifier`. The identifier takes one of two forms, `{"monitor_id":<id>}` for a particular monitor or `{"monitor_tags":[...]}` to select by monitor tags. He writes the `start` and `end` values of the schedule as ISO-8601 timestamps with a zero UTC offset, so his local maintenance times have to be converted to UTC first.